The Claude API, Claude Platform on AWS, and Claude Models on Google Cloud (Anthropic managed) share the same availability for vision, Claude's image input feature. Each of the three offers it for all models, through the Messages API and through Claude Managed Agents alike. None of them carries the base64-only restriction on image sources that applies to Amazon Bedrock.